The `user.message` event, which carries the user's input to a Claude Managed Agents session, is sent at a different moment in each of the two Python custom tool loops. With the simple streaming loop, `client.beta.sessions.events.stream(session.id)` is opened first and the message follows. With the reference custom tool loop, the async pattern that can reconnect and restart, the order is reversed: the message is sent, and only then does the loop start.